Whether an Amazon S3 bucket can move to a different encryption key under Enterprise Frontier Safeguards (beta, Claude Platform) depends on how its IAM roles were made. Roles created with your own tooling can be updated for a new key. Other roles are configured around a single key, with no supported route to a different one: those set up for customer-owned storage by Anthropic's CloudFormation template or its Terraform file.